**Q: I set up a /loop in the same Claude Code session I've been coding in all morning. Any downside?**

There is one, since a `/loop` produces turns while you are not typing. Each time it fires, it runs as a full turn in the session where you set it up and carries that whole conversation with it. If more than an hour has passed since the last turn, it is also a cache miss: the prompt cache, the saved state that makes re-sending history cheap, has expired, so the conversation gets processed again. Lydia Hallie's article "Maximizing the value of your Claude Code sessions" recommends starting a fresh session in another terminal and running the loop from there.